Claude Code Analytics API responses describe three aspects of Claude Code activity: sessions, code changes, and tool usage. The metrics are daily and given for each user, and they include lines of code, commits, pull requests, tool acceptance, and estimated cost by model. Requests authenticate with a Console Admin API key (`sk-ant-admin01-...`), which an organization admin creates on the Admin keys page in the Claude Console. The API is part of the Admin API and is meant for organizations that use the Claude Platform.